**Reviewing edits in the permission request in VS Code**

Some Claude Code users in VS Code would like to look over Claude's edits right in the permission request, with no diff tab. For the new look, Claude Code 2.1.361 (January 6, 2027) made this a choice. The way to get it is to switch off the setting named Open Diff Before Edit.